# Pre-flight checklist for a hand-supplied schema in Claude structured outputs

A raw schema is plain JSON Schema that reaches the Claude API in `output_config.format`, typically because it came from a file, an OpenAPI spec or runtime code. Go through these items before the first request from PHP, Ruby or Rust.

**1. Every object is closed.** Set `additionalProperties` to `false` on each object in the schema.

**2. The keyword is spelled as JSON Schema spells it.** Ruby invites a slip here. The Ruby SDK's own parameters are snake_case, such as `max_tokens` and `output_config`, but inside the schema hash the key stays `additionalProperties: false`.

**3. Nothing unsupported remains.** Unsupported features return a 400 error. Keywords from outside JSON Schema, such as OpenAPI's `nullable`, must go as well. In Rust, `anthropic::json_schema::transform()` offers a shortcut for constraints that the API doesn't support: run the schema through it before sending, and it moves them into field descriptions.

**4. The format type is present where you write it yourself.** A Ruby request spells out `type: "json_schema"` next to `schema:`. PHP's `JSONOutputFormat::with(schema: ...)` and Rust's `JsonOutputFormat::new(...)` can be called with nothing but the schema.

**5. PHP has both wrappers.** The schema is an associative array inside `JSONOutputFormat::with()`, which sits inside `OutputConfig::with()`. Both classes live in `Anthropic\Messages`:

```php
use Anthropic\Messages\OutputConfig;
use Anthropic\Messages\JSONOutputFormat;

$outputConfig = OutputConfig::with(format: JSONOutputFormat::with(schema: [
    'type' => 'object',
    'properties' => [
        'city' => ['type' => 'string'],
        'coastal' => ['type' => 'boolean'],
    ],
    'required' => ['city', 'coastal'],
    'additionalProperties' => false,
]));
```

That value goes in the request's `outputConfig:` argument. The same format in Ruby is:

```ruby
output_config = {
  format: {
    type: "json_schema",
    schema: {
      type: "object",
      properties: { city: { type: "string" }, coastal: { type: "boolean" } },
      required: ["city", "coastal"],
      additionalProperties: false
    }
  }
}
```